# Keeping new conversations free of the "different conversation" error

As long as your code keeps altering content ahead of thinking blocks, freshly started conversations on preserved-thinking models like `claude-fable-5-2` can also meet the Claude API error that a block is "bound to a different conversation". Prevention begins with identifying what the code changes. Replace that edit with an update placed at the end of the conversation. Conversations already under way need consistency too: keep sending them the same `system` and `tools` values that their most recent successful request used. Code that works this way is called append-only.